Permanent removal of a specific chat file is available through the Claude Compliance API, and a deletion cannot be reversed once it is made. The request that does it uses the DELETE method on `/v1/compliance/apps/chats/files/{claude_file_id}`. A GET on that same path only reads metadata, so the HTTP method alone separates a read of the file's metadata from an irreversible, destructive delete.